**`oidc.email_claim` and forwarded identity headers**

`oidc.email_claim` in a Claude apps gateway's `gateway.yaml` names the token claim that holds the developer's email. Set it when your identity provider (IdP) puts the email in a different claim. It matters for an upstream with `forward_user_identity: true` (Claude Code v2.1.233 or later on the gateway), which passes developer identity to a proxy you run. If the IdP token carries no email, that proxy gets only `x-claude-gateway-user-id`, and both `x-litellm-end-user-id` and `x-claude-gateway-user-email` are omitted.